Clinical Trial Forecast, Anthropic's Claude Science skill, offers four run sizes. A trial card is a fact card written for one key trial.

| Size | Trial cards | Research questions | Model rounds |
|---|---|---|---|
| `test` | 3 | 2 | 1 |
| `small` (default) | 8 | up to 8 | up to 2 |
| `medium` | 15 | up to 48 | up to 3 |
| `full` | 25 | up to 128 | up to 3 |

The README recommends beginning with `test` to check the setup. Larger sizes take longer, and a run can last from about an hour to most of a day.